**Worked example: two requests handled with the LaTeX to PDF plugin**

These two cases follow the workflow that the Claude marketplace listing describes for LaTeX to PDF, a plugin for getting documents such as resumes, papers and slides as PDFs. LaTeX is source text that has to be compiled before it becomes a finished document, and a .tex file holds that source.

*Case one: no source exists yet.* A job applicant wants a cover letter as a PDF and has written no LaTeX. The request matches the description of the plugin's latex-to-pdf component, which is for use "before writing or compiling LaTeX" and counts a cover letter among its examples. By the listing's account, Claude writes the LaTeX, compiles it, looks at the first page and the warnings, and hands over the PDF.

*Case two: the source is already written.* A student has a thesis as a zipped project and shares it by link. A thesis is also among the examples given for latex-to-pdf, and so is having a .tex file or an Overleaf project to compile. Here Claude takes the project from the link instead of writing the LaTeX. The remaining steps are unchanged: compilation, a check of the first page and the warnings, and delivery of the PDF.

Only the origin of the LaTeX separates the two cases. The component's description also gives a resume, CV, paper, report and Beamer slides as examples of documents someone might want as a PDF.